A subagent that Claude resumes keeps its `task_id`, so that value alone cannot separate the first run from the second in a TypeScript Agent SDK app. From v0.3.292, each run has its own identifier. It repeats across the run's `task_started`, `task_progress`, `task_updated` and `task_notification` messages and on the run's entry in every `SDKBackgroundTasksChangedMessage`. The user message delivering the run's notification has it too, as `runId` on its origin. On the task messages, this per-run identifier is `run_id`.

```typescript
const currentRun = new Map<string, string | undefined>();

if (message.type === "system" && message.subtype === "task_started") {
  currentRun.set(message.task_id, message.run_id);
}
```